**Finding trends and themes in form responses**

After responses arrive, a form's owner may want to spot trends, surface recurring themes, compare results or get a summary of feedback. Filtering the responses with a natural-language request, seeing them in real time and drawing actionable insights from the data are related needs. The Claude marketplace listing for the Jotform connector says it handles each of these inside Claude.